PDF Tools, a Claude marketplace plugin, works with CSV data in both directions. It can bulk fill many PDFs from CSV data and validate required fields before submission, and its tool list includes `bulk_fill_from_csv` and `validate_pdf`. Going the other way, it extracts structured data from PDFs to CSV, with a tool named `extract_to_csv`.